To run an MCP server as a local program, Claude Desktop on 3P needs to know where the executable is and can also be given arguments and environment variables. In a `stdio` entry of `managedMcpServers`, the executable's absolute path on the user's machine goes in `command`. Each argument becomes its own string in the `args` array, and variables are listed by name and value in `env`. The entry may leave out `command` only when `platformOverrides`, the per-operating-system settings object, supplies one for at least one system.

```json
{
  "name": "example-files",
  "transport": "stdio",
  "command": "/opt/example/files-mcp",
  "args": ["--verbose"],
  "env": { "REGION": "eu" }
}
```